**Implementing MCP without an official SDK: no automatic deprecation notice**

A team that implements the Model Context Protocol without any official SDK, and never checks the changelog, gets no advance notice that a feature is about to be removed. The reason is where the warning lives: it is delivered through official SDKs. That arrangement comes from the Tier 1 SDK obligations of SEP-2596 (Specification Feature Lifecycle and Deprecation Policy, created 2026-04-17), which recorded the gap among its open questions. For such a team, reading the changelog is how a deprecation comes to light.